`network-quality-change` fires in the Zoom Video SDK for Web when network quality changes. The events reference in the partner-built Zoom plugin for Claude gives its payload three fields. `userId` is a number, `type` is `'uplink'` or `'downlink'`, and `level` is a number from 0 to 5, where 0 is unknown, 1 is bad and 5 is excellent.

```typescript
client.on('network-quality-change', (payload: {
  userId: number;
  type: 'uplink' | 'downlink';
  level: number;  // 0-5 (0=unknown, 1=bad, 5=excellent)
}) => {});
```